**Is it true that making a new service account and seeing all the existing ones use the same URL in the Claude API?**

Yes, the path is identical and only the HTTP method changes. Among the Claude API's beta Service Accounts endpoints, a POST to the base path creates a service account, while a GET to it lists service accounts:

```
POST /v1/organizations/service_accounts
GET /v1/organizations/service_accounts
```

Neither path includes a service account ID. Authentication is also the same for the pair: send an OAuth access token with the `org:admin` scope, obtained from `ant auth login --scope org:admin` or a workload identity federation rule. Admin API keys are not accepted for creating or for listing.